A young recruiting agency has dozens of recorded calls and no formal brand documents. Its operations manager worries that guidelines built from conversations will all be marked unreliable.

The Brand Voice plugin by Tribe AI for Claude Cowork has special scoring rules for guidelines generated primarily from conversational sources, when no documents classed as AUTHORITATIVE are available. Voice Attributes derived from 5+ transcripts rate Medium, not Low. A Messaging Framework built from consistent patterns across 5+ calls also rates Medium. In the overall calculation, the weight of Language Patterns rises from 10% to 20%, with that 10% subtracted from Voice Attributes.

The guideline metadata then carries this note: "Guidelines generated primarily from conversational sources — team review recommended to formalize." The manager's team is thus prompted to review the result and formalize it.